A team building a daily Slack digest app has one agent that serves every customer, but each run must read Slack as a different person. Their first attempt copied the agent once per customer.

Claude Managed Agents (beta, header `managed-agents-2026-04-01`) handles this with vaults. A vault is the collection of third-party credentials that belongs to one end user, and it is attached per session, so the agent stays shared. Pass a list of vault IDs as `vault_ids` when creating the session. In the Python SDK:

```python
session = client.beta.sessions.create(
    agent=agent.id,
    environment_id=environment.id,
    vault_ids=[vault.id],
    title="Alice's Slack digest",
)
```

Here `agent`, `environment` and `vault` are resources created earlier. The parameter has other spellings in other SDKs: `vaultIds` in Java, `vaultIDs` in PHP, `VaultIds` in C# and `VaultIDs` in Go.